A model ID that your provider doesn't offer can be refused immediately instead of failing on your next request. Claude Code v2.1.268 or later does this on every provider by confirming the ID the first time a session switches to it, skipping IDs it accepts locally, such as a custom model option. The confirmation covers switches made through an app like the Desktop app or through `setModel()` in the Agent SDK. Switches from a device connected through Remote Control differ: on the Anthropic API the check is local, with no request sent.